**Q: We run long desktop automations, mostly routine clicking with a tricky decision now and then. Would Claude's advisor tool suit that kind of job?**

That is the workload Anthropic singles out. The advisor tool (beta) lets an executor model, such as Claude Sonnet 4.6, consult a higher-intelligence advisor, such as Claude Opus 4.7, during generation. Anthropic's May 13, 2026 article says that for computer use it is most useful on long-horizon tasks where most turns are mechanical clicking but occasional planning moments benefit from Opus-level reasoning. Its examples are choosing which tab to open, recovering from an unexpected modal, and deciding whether to abandon a strategy. Anthropic claims you get close to advisor-solo quality while the bulk of token generation happens at executor rates. It classed the technique as experimental.